While reviewing how the analytics team uses Claude, Daniel notices that one data scientist keeps running into her spending cap partway through valuable work. He would like to fix it on the spot instead of switching to another task and losing the thread.

In Claude Enterprise, a smart report (a report on what a team gets done with Claude and what it costs) allows this. If a spend limit is holding someone back, admins with billing permission can raise it from the report. The condition matters: the option belongs to admins who hold billing permission. Daniel has that permission, so he can raise the data scientist's limit from the report he is already reading. An admin without it would need someone with billing permission to make the change.